**Q: My manager worries that prompting a quiet agent for updates will raise our Claude bill. Are there any numbers on cost or benefit?**

**A:** Anthropic tested it on Claude Opus 5.5 and found no measurable change in cost. The benefit was visible: the share of coding tasks containing a long silent stretch fell by roughly half. The technique counts tool-calling steps that show the user nothing and, after several of them, sends a turn-scoped system message (a beta instruction with `"clear_at": "next_user_message"`, in effect until the next user message) asking Claude to say briefly what it's doing. When you report this to your manager, keep the conditions attached: the result comes from Claude Opus 5.5 on coding tasks, and long silences became rarer without disappearing.